After an agent is unpaused on self-hosted Claude Managed Agents running on Docker Compose, a session's `/workspace` volume can be deleted if the session has exceeded its idle limit. Time spent paused can count toward that limit. The deletion comes from the next check following the unpause, and checks happen every hour or when there is a restart.